While porting a Python service to TypeScript, a backend developer at a travel company gets stuck on a function that accepts an object nobody ever described.

```python
def register(handler):
    handler.setup()
    return handler.run({"retries": 3})
```

Mike Krieger's Python-to-TypeScript migration had this same gap, which Anthropic's July 16, 2026 article on code migrations with Claude Code names as interfaces and contracts. Python doesn't require declaring what shape of object a function accepts or what it returns. Any object with `.setup()` and `.run()` works above, and learning which objects are actually passed in means reading the whole codebase. TypeScript requires the contract to be written down before the code compiles:

```typescript
interface RunResult { ok: boolean }

interface Handler
{ setup(): void;
run(opts: { retries: number }): Promise<RunResult>;
}

function register(handler: Handler): Promise<RunResult> {
handler.setup();
return handler.run({ retries: 3 }); }
```